Suppose a hook written by Fatima, a DevOps contractor, is halfway through rewriting a counter in its settings file when the process gets interrupted. She wants to be sure the file can't be left broken. The plugin-settings reference in Claude Code's plugin-dev toolkit recommends an atomic update: write the new content to a temporary file, then move it over the original.

```bash
TEMP_FILE="${FILE}.tmp.$$"
sed "s/^field: .*/field: $NEW_VALUE/" "$FILE" > "$TEMP_FILE"
mv "$TEMP_FILE" "$FILE"
```

According to the reference, this prevents corruption if the process is interrupted. It lists the in-place alternative as an anti-pattern, because it can corrupt the file on interruption:

```bash
# BAD: Can corrupt file if interrupted
sed -i "s/field: .*/field: $VALUE/" "$FILE"
```

The ralph-loop plugin uses the temp-file approach to increment its `iteration` field.